**Q: My machine doesn't have python3. Will the code-modernization plugin's modernize-assess command stop at the end, and what do I run afterwards?**

It won't stop. The final step refreshes the HTML report at `analysis/$system/REPORT.html` by running:

```
python3 "${CLAUDE_PLUGIN_ROOT}/scripts/build_report.py" $system
```

The command treats this refresh as a convenience. If the script fails or `python3` is missing, Claude is told to say so in one line and carry on. It then tells you that the assessment is ready at `analysis/$system/ASSESSMENT.md` and names the next step, where `$system` is the name of the system you assessed:

```
/code-modernization:modernize-map $system
```